Ingrid is an infrastructure administrator whose organization routes its remote Claude work to its own machines instead of Anthropic's. One team keeps its code on a git host other than GitHub and asked whether the usual GitHub requirement blocks them.

Claude Code cloud sessions run on Anthropic-managed infrastructure by default, or on an organization's self-hosted environment when routed there. The rule that repository cloning requires GitHub is stated for Anthropic-hosted environments. For a self-hosted environment, using a repository on another git host is governed by the requirements for starting a session with the `--environment` flag.

Ingrid's next step is to check the team's repository and setup against those `--environment` requirements before telling them it will work. She also warns them that pull request creation in cloud sessions requires GitHub, so they shouldn't count on Claude opening one on their host.